`tool_name` (the tool's name) and `tool_info` (who runs or provides the tool) appear on `tool_use` blocks in Inference hooks tool call frames, which go to a Claude Enterprise organization's AI security server. Logging both and reviewing the log regularly is how an organization checks its rules against its own traffic. This Python function records them from a parsed frame:

```python
import logging

def log_tool_labels(frame):
    for block in frame["messages"][-1]["content"]:
        if block["type"] == "tool_use":
            logging.info("%s %s", block.get("tool_name"), block.get("tool_info"))
```